The Zapier connector for Claude provides eight workflow tools and four workflow draft tools, which its marketplace listing gives by name. The workflow tools are:

```
create_workflow
get_workflow
list_workflows
update_workflow
enable_workflow
disable_workflow
run_workflow
import_zap_to_workflow
```

The draft tools are:

```
create_workflow_draft
update_workflow_draft
run_workflow_draft
publish_workflow_draft
```

The name `import_zap_to_workflow` refers to Zaps, which are Zapier's automations.